Bundling a validation script is an advanced technique from Anthropic's "The Complete Guide to Building Skills for Claude." For critical validations, the guide suggests that authors consider including a script that performs the checks programmatically instead of relying on language instructions. Its reasoning is brief: "Code is deterministic; language interpretation isn't." The guide refers readers to the Office skills for examples of this pattern.